**Can a compaction summary itself get refused? What would my handler see?**

*Chatty question from a C# shop: we pause after each compaction and log why things went sideways.*

It can. Safeguards may block the summary during threshold compaction (Claude Messages API, beta `compact_20260112` edit). With `pause_after_compaction` on, the API still pauses, and your handler sees three things:

- A `compaction` block with no content (`Content` is `null` in C#).
- Stop reason `refusal`, not `compaction`.
- The policy category, if there is one, in `stop_details`.

For your logs, that last field is `StopDetails` in C# and Go, and `stopDetails` in Java and PHP. Don't assume a category is always present. Because no summary exists, keep the original messages when you continue the conversation.